**File checks in Inference hooks: the basic model**

A file check is an Inference hooks feature for Claude Enterprise organizations. When a member uploads a file on claude.ai, Anthropic sends details about it to the organization's AI security server, the service that returns allow or deny verdicts. That server gets to accept or reject the upload before the file is stored and before Claude sees it.

The feature is in beta, and being on Claude Enterprise doesn't guarantee access. Some organizations can't use it, and those on a HIPAA-ready Enterprise plan are one such group.

The request that a file check sends has its own name, the *file frame*. It describes three things:

- **The file:** its metadata and sensitivity labels.
- **The person:** the member's ID, email address and group names, each one when it is available.
- **The context:** the app that the member used, plus the conversation ID if that app sends one.

The file's content is a conditional part of the frame. It is included only when the **Send file content** setting is on. With that setting off, the frame still carries the sensitivity labels, so a security team can check Microsoft Purview sensitivity labels (MIP labels) without inspecting the full file.

A server receiving the frame answers with one of two verdicts. With **Check files** and **Enforce verdicts** on, outside shadow mode and inside the rollout percentage, `allow` lets the file continue as it normally would. A `deny` refuses that upload: Anthropic neither stores the file nor passes that upload on to Claude.